Compliance API content endpoints, such as those for chats and files, require scopes that only a Compliance Access Key can carry, and that key is created in claude.ai. A standalone Claude Console organization, meaning one that has no parent organization, cannot create a Compliance Access Key. As a result the content endpoints are unavailable to it. Its organization admin can create a Console Admin API key, but that key type gets a 403 from content endpoints.